`diagnosis_state` and `technician_step` are required fields in the downtime record of Anthropic's claude-for-manufacturing plugin, and both shape how `daily-production-report` presents a cause. Under the plugin's downtime record contract, a `diagnosis_state` of `advisory` means the cause is attributed as proposed, never as established. A `technician_step` of `skipped` or `pending` must be named beside the cause, in the report and on the dashboard. Both cases count as degrades. The contract's sample record has:

```yaml
diagnosis_state: advisory
technician_step: pending
```